Between 400 and 700 words is the length Anthropic's Small Business plugin recommends for a job posting. Going past 900 words is said to lose candidates, while falling below 300 makes the post feel thin. These figures are the claim of the Job Post Structure Guide, which Claude is told to use for every post written with the plugin's job-post-builder skill.